**The filtering rule that `display: "updates"` provides**

The thinking setting `display: "updates"` in the Claude API returns the text of progress updates, the notes that supported models such as Claude Opus 5.6 and Claude Fable 5.2 write between tool calls. It requires the beta `thinking-display-updates-2026-08-18`. With both in place, one test is enough: a `thinking` block that contains text is a progress update. The alternative value `"summarized"` fills in update text too, but under it nothing distinguishes an update from reasoning, so the same test does not work.